A ticket on a language school's sprint board reads only "get an autonomous homework grader running," and the developer assigned to it needs to split it into subtasks. With Claude Managed Agents (beta), a first run breaks into four, in this order. Create an agent, meaning the model, system prompt, tools, MCP servers and skills. Set up an environment, the configuration for where sessions run. Start a session, which is a running instance of the agent within that environment working on a specific task. Finally, stream the agent's responses. If she would rather not do the setup by hand, Claude Code can set up the agent for her when she enters this command:

```text
/claude-api managed-agents-onboard
```

Either way, on the Claude API she needs a Claude Console account and an authentication method beforehand.